**Q: Finished with a Bedrock session in Go. What are my options for getting rid of it?**

There are two in the Anthropic Go SDK: delete it or archive it, both through the beta resource `client.Beta.Bedrock.Sessions`.

`Delete` sends DELETE /v1/sessions/{session_id} and returns `*anthropic.BetaManagedAgentsDeletedSession`. `Archive` sends POST /v1/sessions/{session_id}/archive and returns the regular session type, `*anthropic.BetaManagedAgentsBedrockSession`. Because those return types differ, the two results need separate variables. Each method takes a context, the session ID and its own body type, and each also returns an `error`.

```go
// deleteBody is an anthropic.BetaBedrockSessionDeleteParams
deleted, err := client.Beta.Bedrock.Sessions.Delete(ctx, sessionID, deleteBody)

// or: archiveBody is an anthropic.BetaBedrockSessionArchiveParams
archived, err := client.Beta.Bedrock.Sessions.Archive(ctx, sessionID, archiveBody)
```